**When several copies of my MCP App widget are comparing notes, how exactly is "newest" decided, and what if two share a timestamp?**

The supersession election compares three values in order, and the sibling with the greater value counts as younger. First is `createdAt`, the server wall-clock time, which the widget stores as `orderKey`. A tie goes to `seq`, the server's monotonic counter, but only when both instances have a `seq` and the two differ. The last resort is the instance ID, which makes the outcome deterministic.

```ts
function isYounger(other: { orderKey: number; seq?: number; instanceId: string }) {
  if (other.orderKey !== orderKey) return other.orderKey > orderKey!;
  if (other.seq != null && seq != null && other.seq !== seq) return other.seq > seq;
  return String(other.instanceId) > String(instanceId);
}
```

The bare `orderKey`, `seq` and `instanceId` in this TypeScript are the widget's own values.